**VideoQuality enum (Zoom Video SDK for Web)**

`VideoQuality` is the enum that names video quality levels in the Zoom Video SDK for Web. It has five members, numbered upward from 0: `Video_90P` is 0, `Video_180P` is 1, `Video_360P` is 2, `Video_720P` is 3 and `Video_1080P` is 4. The `Stream` media object's `getVideoMaxQuality()` method returns a value of this type.

```typescript
enum VideoQuality {
  Video_90P = 0,
  Video_180P = 1,
  Video_360P = 2,
  Video_720P = 3,
  Video_1080P = 4
}
```